**Why a model or effort edit doesn't affect a running Claude Code session**

You edit the model or effort value in a settings file, save it, and the open Claude Code session carries on as before. That is expected, because a handful of keys are loaded a single time when the session begins. The in-session commands do the job: `/effort` covers what `effortLevel` and `modelSettings` control, and `/model` covers the `model` key. Administrators meet the same behavior with certain keys of their own, such as `requiredMinimumVersion`, which take effect after a restart.